**Briefing for account administrators: the Checkly plugin for Claude**

*What it is.* The Claude marketplace carries a plugin named "Checkly" (checkly-mcp). It is Checkly MCP, which the listing identifies as Checkly's official MCP (Model Context Protocol) server, a server that exposes named tools to an agent. The listing says that it lets users access and manage their monitors, tests, alerts and status pages.

*Account tools.* Six of the 24 listed tools have "account" in their names, and they fall into three groups:

- **Entitlements:** `get-account-entitlements`
- **Members:** `list-account-members` and `invite-account-member`
- **Account environment variables:** `list-account-environment-variables`, `get-account-environment-variable` and `create-account-environment-variable`

*Status page tools.* Five tools deal with status pages and their incidents. Two concern the pages (`list-status-pages`, `get-status-page`), and three concern incidents (`list-status-page-incidents`, `get-status-page-incident`, `create-status-page-incident`).

*Tools that add something.* Of the 24 names, 21 start with `get-`, `list-` or `fetch-`. The other three start with `create-` or `invite-`, and all three belong to the groups above:

| Tool | Area |
|---|---|
| `create-account-environment-variable` | Account environment variables |
| `invite-account-member` | Account members |
| `create-status-page-incident` | Status page incidents |

No listed tool name begins with update or delete.